Screen 1 of the invention-intake skill, in Anthropic's claude-for-legal ip-legal plugin, is called "Novelty signals" and asks whether the disclosure describes something new. Its scope is narrow: it examines only the disclosure's own description for self-evident novelty problems. It is not a full novelty analysis, because that requires a prior-art search. When a disclosure is ambiguous on novelty, the skill has Claude mark it 🟡 (flagged) and leave the question for the prior-art search to settle.